**I'm new to this. If I share a page with the Send plugin for Claude, I figure there's no way to lock it or see how it's doing. True?**

That isn't what Send's listing in the Claude marketplace says. The listing states that you can password protect, so there is a way to lock what you share. It also says you get analytics. In the same passage it names four other products that Send can be used with: Notion, Dropbox, Figma and Drive. Send itself is a plugin that takes HTML you create in Claude and publishes it as a sharable link, and these features are the listing's claims about it.